**"Always applied" keys in Claude Desktop on 3P**

"Always applied" describes one of the two ways that a Claude Desktop on third-party (3P) configuration key reaches a Code session, where Code is the embedded Claude Code interface. Claude Desktop passes these keys directly to the Claude Code process. The inference provider and the models are examples. Claude Code's own managed settings, such as a `managed-settings.json` file, don't affect them, although some always-applied keys have exceptions.